**When customers are the ones using Claude**

A startup sells a contract-review product to law firms, whose staff use Claude through it. The startup's admin tried to connect the Azure subscription in Anthropic's Verification Portal. Verification passed, the link did not appear, and his instinct is to run the whole flow once more.

He shouldn't. If your own customers use Claude through your product and the portal verifies an Azure subscription without linking it, don't link again. Contact the Anthropic account team instead.

This rule comes before the advice attached to individual messages. Steps such as deploying a model and linking again, or linking once more, are for organizations whose own customers don't use Claude through their product.

He should also leave the setup in Azure as it is. Access was verified, so that part already works.